**Hearing about new Claude Desktop releases as they appear**

Administrators who want notice of every new Claude Desktop release can have it delivered instead of checking by hand. Such notice helps teams whose devices follow `staggered`, the slower release channel, since its weekly Thursday schedule is only a guide and Anthropic may choose another day or release. The way to get word of each release at the time it comes out is to subscribe to the RSS feed of the Claude Desktop changelog.